**When does keeping data separate justify a second Claude Enterprise organization, and who should sign off on it?**

A split along a data-isolation line is justified when one part of the company must be walled off from another's data, by regulation or contract. You draw the boundary where the isolation requirement is, and each resulting organization (the boundary around members, groups, settings, and data) is configured as its own rollout.

Your compliance owner signs off. That person needs to confirm that an organization boundary satisfies the requirement before you draw the line.

Being regulated doesn't automatically call for a split. A unit that needs only tighter controls, with no requirement to be kept from other units' data, can stay in one organization and be managed with groups and permissions.